**I'd like my data libraries already sitting in the sandbox before the agent gets to work. Where do I declare them in Claude Managed Agents, and is there a catch?**

List them under `packages` in the cloud environment's `config`, grouped by package manager. Claude Managed Agents (beta) installs them into the sandbox before the agent uses it. The catch concerns networking: when the type is `limited`, `allow_package_managers` must be `true` in `networking`, otherwise the API turns the request down with a 400 error. A Python SDK example that satisfies both:

```python
environment = client.beta.environments.create(
    name="data-analysis",
    config={
        "type": "cloud",
        "packages": {
            "pip": ["pandas", "numpy", "scikit-learn"],
            "npm": ["express"],
        },
        "networking": {"type": "limited", "allow_package_managers": True},
    },
)
```